**A colleague moved to a lesser role, yet their scripts still remove members**

In Claude Enterprise, this is expected behavior. Say a colleague once created a key that can remove members and has since been given a lower role. Requests sent with that credential succeed just as before. A role downgrade neither deactivates nor narrows it: the Admin API key carries on with its original scopes, which in this example include `write:members`.